An operations manager at a design agency also handles HR, and her information is scattered. The policy library sits in SharePoint, and time-off balances and employee records live in BambooHR. She copies from both whenever she prepares a report with Claude.

Connectors, which give Claude access to tools a team already uses, cover both places. The Microsoft 365 connector suits a policy library kept in SharePoint or OneDrive, and the BambooHR connector covers employee records, time off, and reports. Two other connectors serve teams on different tools. Google Drive fits a team that keeps its handbook, the handbook's addenda, and its onboarding template in Drive, while Gusto supplies headcount and people data for reports. Claude reads connected tools with the same permissions she has, and depending on her permission setting it asks for approval before an action such as changing a record.